**Matching rules that apply to workload authorization grants**

Workload authorization grants add a credential type, `wag`, to Claude Managed Agents vaults, but they add no rules for conflicts. If some other credential matches the same MCP server, the beta `wag` type is treated as any MCP credential would be. Duplicates within a single vault fall under the general rules for adding a credential. Matches spread over several vaults fall under the general rules for referencing vaults at session creation.